**Q: I'm new to the policy-starter skill in Anthropic's claude-for-legal repository. The first two items on its checklist are "Scope" and "Permitted and prohibited uses." What goes in each?**

These are the first two of ten sections that the skill, part of the ai-governance-legal plugin, offers for a draft AI usage policy. Scope answers three questions. It says who the policy applies to (all staff, certain roles, contractors), which tools it covers (GenAI only, all AI, specific vendors), and what data is in or out of scope. Permitted and prohibited uses sorts the ways people might use AI into the approved categories, the red lines, and the "ask first" cases. Both belong to the skill's default starter pack for a firm or in-house legal team that has never had a policy.